**Q: Working on Claude Code Action and something's misbehaving. Recommended ways to debug?**

Three are listed in the contributing guide for anthropics/claude-code-action. In development, use `console.log`. For runtime issues, check the GitHub Actions logs. When you run act, the nektos/act tool that the project's test script installs automatically, add the `-v` flag to get verbose output:

```bash
act push -v --secret ANTHROPIC_API_KEY="$ANTHROPIC_API_KEY"
```

That command passes the value of your `ANTHROPIC_API_KEY` environment variable to act as a secret of the same name, so the variable should already be set as in the project's setup steps. Docker has to be running before you use act.